When the Litigation Counsel Plugin (`litigation-legal`, in the anthropics/claude-for-legal GitHub repository) builds a status rollup across a portfolio, it relies on a single authoritative record that its skills are able to parse. That record gives each matter exactly one row and keeps closed matters alongside open ones. It is the ledger file `_log.yaml`, stored at the top of the `matters/` folder.